**Review runs** is a per-repository setting in Claude Code Review that decides when the repository's pull requests get reviewed. It offers three options: **Once after PR creation**, **After every push**, and **Manual (@claude review)**. No matter which one an Owner or Claude Ship admin selects, automatic reviews skip draft pull requests and pull requests that come from forks.